**Removing a chat message from a live Zoom webinar**

To take down a single chat message in a live webinar, a developer sends a DELETE request through the Zoom Meetings API to `/live_webinars/{webinarId}/chat/messages/{messageId}`, filling in the webinar ID and the message ID. In the Meetings endpoint inventory of the partner-built Zoom plugin, part of Anthropic's knowledge-work-plugins GitHub repository, this call is summarized as "Delete a live webinar message" and has the operation ID `deleteWebinarChatMessageById`.